Mateo wrote one generic Go helper to print every listing in his Anthropic organization report. It accepts the results for people and workspaces, but the compiler rejects it as soon as he passes in a workspace's rate limits or service accounts.

The cause is that the beta `List` methods for users and workspaces under `client.Beta.Organization` in the Anthropic Go SDK return two different pagination types. `Users.List`, `Workspaces.List` and `Workspaces.Members.List` return `*pagination.Page[...]`. `Workspaces.RateLimits.List` and `Workspaces.ServiceAccounts.List` return `*pagination.PageCursor[...]`. A helper whose parameter is `*pagination.Page[T]` fits only the first group, so he declares variables and parameters with the type each method returns.

```go
var users    *pagination.Page[anthropic.BetaOrganizationUser]
var spaces   *pagination.Page[anthropic.BetaWorkspace]
var members  *pagination.Page[anthropic.BetaWorkspaceMember]
var limits   *pagination.PageCursor[anthropic.BetaWorkspaceRateLimit]
var accounts *pagination.PageCursor[anthropic.BetaServiceAccountWorkspaceMember]
```